The effort level in Claude's model menu can be raised for more complex, multi-step tasks such as building a proposal deck. An alternative is to turn on thinking, if the selected model has that toggle. Either setting leads Claude to consider sophisticated layouts and narrative structure throughout the slides. This step is optional.